A web page that sits behind a password is not accessed for training data, and a CAPTCHA control is not bypassed to reach content. Licensed data gets a different safeguard, which is due diligence on what is being licensed. These practices are examples of the strict policies and guidelines under which Anthropic operates when it gathers data to train Claude, and their purpose is to reduce the effect of training on individuals' privacy.